**Q: I'm new to Claude Code and was poking at the `teammateMode` setting. I typed `"iterm"` because that's my terminal, and now it complains. What does it want?**

You're one character short: the accepted spelling is `"iterm2"`. Claude Code's `teammateMode` setting takes one of four values, which are `"auto"`, `"tmux"`, `"iterm2"` and `"in-process"`. A value outside that set brings up this message:

```
"teammateMode" must be one of "auto", "tmux", "iterm2", "in-process"
```

In your case the corrected line is:

```
"teammateMode": "iterm2"
```

If you pick `"in-process"` instead, keep the hyphen between the two words, as the message shows it.